# How to Migrate Away from MCP Roots, Sampling, and Logging

Revision 2026-07-28 of the Model Context Protocol (MCP) specification deprecated three features at once under SEP-2577: Roots, Sampling, and Logging. An existing client or server does not break because of this, since all three stay fully functional during the deprecation window. New implementations, however, should not add support for them. The steps below follow the migrations that the revision suggested.

**Step 1: Find the dependencies.** Search the code for the methods `roots/list` and `sampling/createMessage` and for the log notification `notifications/message`. Each match shows a place where one of the deprecated features is in use.

**Step 2: Replace Roots.** A server that learned about directories or files through Roots should receive them another way. Three channels were suggested: tool parameters, resource URIs, or server configuration. A tool that searches a project, for example, can take the directory as one of its parameters.

**Step 3: Replace Sampling.** The suggested substitute was direct integration with LLM provider APIs. Code that obtained model output through Sampling calls the provider's API itself.

**Step 4: Replace Logging.** Two options were given. On the stdio transport, write log output to `stderr`. Alternatively, use OpenTelemetry. In Python, the first option needs only the standard library:

```python
import sys

print("index rebuilt", file=sys.stderr)
```

**Step 5: Keep new code clear of all three.** A project started against revision 2026-07-28 has nothing to migrate and can begin with the substitutes from steps 2 to 4.